**Q: I'm new to this, so apologies if it's basic. We set up a lot of customers and suppliers, send quotes, and handle purchase paperwork. Which tools in Meridian Connector for Xero relate to that?**

Several of the tools on its Claude plugin marketplace listing fit that work. For contacts, Meridian Connector for Xero lists `create-contact`, `create-contact-group` and `add-contact-group-contacts`. Items and quotes are covered by `create-item` and `create-quote`. On the purchasing side there are `create-purchase-order` and `download-purchase-order-pdf`. For attachments, the listed tools are `create-attachment-upload` and `download-attachment`. The connector is a way to delegate client accounting work to Meridian Starter from Claude or Cowork, across the Xero clients that your firm authorizes.